**`Condition.code` in clinical-note-extract's FHIR export**

The clinical-note-extract skill in anthropics/healthcare builds `Condition.code` from two inputs when it exports FHIR. The first is a field's `value`, meaning what the extraction worker read in the clinical note. The second is the result of the terminology check, the validation step that looks a value up through a connector. Together they form a `CodeableConcept`, with the extracted value as its text:

```
{text: value, coding: [{system, code, display}]}
```